A graduate student gets a startling result: a strong model fails a task that looks trivial. His results file holds only pass or fail for each task, so he cannot tell what happened.

The audit checklist in Anthropic's eval-audit-and-sweep skill, from the "Picking the Right Model" workshop, calls the missing practice "the single highest-leverage habit for making an eval debuggable". That habit is saving full per-task trajectories: the raw transcript with every message, every tool call and result, and every error, persisted per task and not reduced to a final score.

The transcript is what shows whether a surprising result is a fact about the model or a bug in the eval. The checklist also says the grader's own inputs and outputs should be saved alongside pass/fail, so failures can be spot-checked without re-running.